At a logistics firm, the help desk handles a steady stream of employees asking to use Zoom apps. The team lead wants an internal tool that answers those requests, pre-approves some apps, and turns an app on or off for a given person.

The permission for this is the classic OAuth scope `marketplace_app:write:admin`. The Zoom plugin for Claude (anthropics/knowledge-work-plugins) gives its description as "View and Manage marketplace app information for the account". Like `marketplace_app:write`, it covers creating apps, deleting an app and updating an app by manifest. It also covers:

- enabling or disabling user app subscription
- updating the app pre-approval setting
- adding app allow requests for users
- updating an app's request status
- generating a Zoom App Deeplink

These five APIs are absent from the list for `marketplace_app:write`, so the help desk tool requests the admin scope.